**Q: How are reading questions stored in an ELA `lesson.json`? Is there a spot for answer notes?**

Anthropic's `k12-lesson-plan-creation` skill gives each text-dependent question or writing task a numbered key under `shared`, running from `shared.q1` through `shared.qN`. Every entry follows one shape:

```
{student: <prompt>, teacher?: <what a strong answer cites>}
```

The `student` field holds the prompt. The `teacher` field is the spot for answer notes: it says what a strong answer cites, and the question mark in the shape marks it as optional. Writing tasks use the same numbered keys as the questions. The mapping comes from the skill's ELA reference in the GitHub repository anthropics/k12-teacher-skills.